**I'm building an alert that cross-checks Claude's cache diagnostics result with cache read tokens. Can I run that logic on every response?**

Only on some. Cache diagnostics compares a Messages API request with an earlier one, and pairing its result with `usage.cache_read_input_tokens` makes sense only on turns where you sent a real response `id` as `previous_message_id`. Exclude first turns, where that value is `null`.

Skip these outcomes as well:

- `{"cache_miss_reason": null}`: the comparison was still pending, so treat it as inconclusive and check the next turn.
- `cache_miss_reason.type` of `previous_message_not_found` or `unavailable`: no comparison was produced.

What remains for your alert is a `diagnostics` value of `null`, or one of the types `model_changed`, `system_changed`, `tools_changed` and `messages_changed`.